# One Server Tool Call, Three Delivery Modes in the Claude API

When Claude uses a server tool such as web search, the API runs the call itself inside a server-side agentic loop. The response records the call as a `server_tool_use` block, and the outcome as a result block such as `web_search_tool_result`. How those blocks reach you depends on how the request was sent.

| Mode | What you receive |
|---|---|
| Synchronous | A response holding the blocks; a long turn may stop with `pause_turn` |
| Streaming | Events within the ordinary server-sent events (SSE) flow |
| Batch | The same loop, with a higher iteration limit per turn |

## Streaming

A directly called `server_tool_use` block looks like a client `tool_use` block on the wire: `content_block_start` opens it, and `input_json_delta` events deliver its input. The result block has no deltas at all. It comes whole in one `content_block_start`.

"Directly called" refers to `allowed_callers`, the field governing how a tool is invoked. `"direct"` means Claude calls it, a value like `"code_execution_20260120"` means the call comes from a code execution container, and both can be allowed. Web tool versions before `_20260209` default to `["direct"]`, while the `_20260209` versions allow only the code execution caller unless you change the field.

## Batch

All server tools work in batches, which suit jobs like adding web information to a dataset or running analysis code across many files. Exhausting the iteration limit ends the response with `stop_reason: "pause_turn"`, and a follow-up request containing the returned content resumes it. For requests that enable Resumable Messages (beta), the continuation goes in a later batch and includes the resumption token alongside the paused content.